Samuel runs a long tutoring chat for chemistry students. Each time the conversation hands back a condensed history, his code saves it and resends all of them. The latest request fails.

Those saved pieces are `compaction` blocks, and the Claude Messages API does not accept several of them with content in one request. When `messages` holds more than one `compaction` block with content, the API returns HTTP 400 with `error_code: "compaction_block_ambiguous"`. The `details` object, `CompactionBlockAmbiguousErrorDetails`, repeats that code.

The fix is to send only the block that the conversation returned last. Samuel changes his code so that each new `compaction` block replaces the stored one instead of being added next to it, which leaves a single block, the most recent, in `messages`.